The first install attempt died halfway, and an engineer at an online bookshop, who wants Claude to query the returns system, is about to wipe the namespace and begin again from nothing.

With an MCP tunnel for Claude Enterprise, that is the wrong move. After a Helm install fails with a hook error, neither the `mcp-tunnel` Secret nor its namespace should be deleted, because the Secret can hold a certificate authority (CA) that is already on the tunnel.

The engineer reads the setup Job's log, looks the message up among the setup errors, and corrects it:

```bash
kubectl -n mcp-tunnel logs job/mcp-tunnel-setup
```

If the Job's pod never started, the engineer corrects what this names:

```bash
kubectl -n mcp-tunnel describe pod <pod>
```

The last step is running setup again; that procedure says when `helm uninstall` is appropriate. Research preview tunnels require release 3.0.0 or later, and a differently named install substitutes its name.